Stable status applies to mid-conversation system messages, the `role: "system"` entries appended within a Claude conversation, on these platforms: the Claude API, Claude Platform on AWS, Amazon Bedrock, Microsoft Foundry, Claude Models on Google Cloud (Anthropic managed) and Claude Models on Google Cloud (Google managed). One limit concerns `bedrock-runtime` on Amazon Bedrock, where support is also stable but comes through InvokeModel only. Converse does not support the feature there. A supported model, such as `claude-sonnet-5-6`, is required as well.